No summary text shows up during the reasoning phase when an app streams from Claude Opus 5.6 or Claude Sonnet 5.6 with `display` set to `"summarized"` in the Messages API. That is expected: on those two models, a streamed thinking summary is delivered only once the reasoning has finished. An app that needs something on screen sooner can use thinking titles, which give a short status line while Claude thinks.